The `default` field in Model Context Protocol (MCP) elicitation primitive schemas supplies a starting value for information that a tool requests from the user on demand. SEP-1034 (created 2025-07-22, Final) makes the field optional, which maintains full backward compatibility. When a server does include it, the value must match the schema's type: a string for StringSchema and EnumSchema, a number for NumberSchema, and a boolean for BooleanSchema. The current MCP specification remains the authority on requirements.